**Planning table: splitting a study-notes product between app and server**

A team is building a study-notes product with a visionOS 27 app and a small back end. The app talks to Claude through Claude for Foundation Models, Anthropic's beta Swift package for Apple's Foundation Models framework. Before assigning tickets, the lead sorts the work by one test: can Apple's Foundation Models provider protocol express the Messages API feature that the ticket needs? If it cannot, the package does not offer the feature.

| Ticket | Feature needed | Through the Swift package? |
| --- | --- | --- |
| Answer a question as it is typed out on screen | Streaming | Yes, with `streamResponse(to:)` |
| Look up current facts | Web search server tool | Yes, with `serverTools:` |
| Summarize every saved note in one bulk job | Batch processing | No |
| Upload course material as stored files | Files API | No |
| Show a prompt's token size before sending | Token counting | No |

The three "No" rows share a cause. Bulk batches, uploaded files, and a token count each lack any representation in Apple's protocol, which leaves `LanguageModelSession` nothing to call. The lead moves those tickets to the back end, where one of Anthropic's Client SDKs provides direct Messages API access in another language.

She also records the other known exclusions so that future tickets are routed correctly: stop sequences, beta headers, and prompt caching controls. Together with batch processing, the Files API, and token counting, these are named examples of features that the package leaves out, and others with no protocol counterpart are excluded too.